**Q: I'd love to stop hardcoding what each Claude model supports in my PHP app. Did the SDK ever start exposing that sort of thing on the model objects?**

It did, and the information grew over three releases of the Anthropic PHP SDK. Version 0.55.0 (2026-10-06) added `line` to model objects. It also extended model capabilities with web search and code execution support and with `disabled` among the thinking types.

A day later, 0.56.0 (2026-10-07) added lifecycle stage fields and a filter to `/v1/models`. Then 0.59.0 (2026-10-15) added `between_tools` to the thinking types in model capabilities. Use 0.59.0 or later to have all of these.